**`pairing` versus `allowlist` in the Telegram plugin**

`pairing` and `allowlist` are access policies in the Telegram plugin of Anthropic's claude-plugins-official repository. The `/telegram:configure` skill describes `pairing` as "a temporary way to capture Telegram user IDs you don't know" and says it should be turned off once the IDs are in. It names `allowlist` with a defined list as the goal for every setup. The skill's instructions to Claude read: "Never frame `pairing` as the correct long-term choice. Don't skip the lockdown offer."